To make it look as though Claude had handed over a style guide earlier in the chat, a magazine's copy-editing tool inserts that guide into one of Claude's own past turns. Calls made with Claude API version `2026-10-21` now fail before any reply is produced.

The inserted guide is a `document` block, and Claude's turns are messages with the `assistant` role. On API version `2026-10-21`, a `document` block placed directly in an `assistant` message is a validation failure: the API returns HTTP 400 `invalid_request_error`.

A 400 is not retryable, so the request has to change. The developer should go through the `messages` array before sending and make sure that no `assistant` message directly holds a `document` block. The same version also rejects a `text` block with non-empty `citations` in a `user` message, which a single pre-send check can cover.